**Is Claude in Amazon Bedrock stuck in `us-east-1`? We deploy in several regions and shelved it for that reason.**

That limit described the research preview announced on April 7, 2026. On April 16, 2026, Claude in Amazon Bedrock opened to all Amazon Bedrock customers, in 27 AWS regions with global and regional endpoints.

Claude Opus 4.7 and Claude Haiku 4.5 were the models offered self-serve from the Bedrock console in that release. Requests went through the Messages API endpoint at this path:

```
/anthropic/v1/messages
```

It's worth reopening the evaluation and checking whether your regions are among those covered.